**`always_ask` and `auto` as the two routes to `ask`**

`always_ask` and `auto` are the two permission policies in Claude Managed Agents (beta) that can produce the outcome `ask`. With `always_ask`, each call waits for your approval. With `auto`, a call gets `ask` when the server reaches no determination about it. In either case the session emits a tool-use event: `agent.tool_use`, `agent.mcp_tool_use` or `agent.custom_tool_use`. Your application replies by sending a `user.tool_confirmation` event for that call.